Three unattended jobs sit on a real-estate listings company's Claude bill: a regression evaluation of its prompts, a backfill of descriptions for older listings, and a research agent running in Managed Agents sessions. Prompt caching is in place, and the team wants the next saving that costs no quality.

For unattended agent work on the Claude API, batch processing is the second-largest free lever after caching, where "free" means paying less without lowering output quality. It takes 50% off every token, and evaluation runs, backfills and scheduled jobs are its typical uses. The evaluation and the backfill both fit, provided that each request is single-shot and results can arrive asynchronously within 24 hours.

The third job is excluded, because batch processing is not available for Managed Agents sessions.